Authentication to a remote MCP server is the step in which a user proves access to an internet-hosted Model Context Protocol server that Claude is being connected to through a Custom Connector. Most remote servers require it, commonly through OAuth, API keys, or a username and password. During this step the user should review the permissions that the server requests. Caution is advised in particular when those permissions would grant access to sensitive data or systems.